One failure in Claude's tool use, such as a value passed in the wrong format, calls for a narrow edit. With the Claude Messages API, the first step is locating which part of the tool definition is responsible. The second is editing that part and leaving the others unchanged. The third is running the eval again, meaning the fixed, scored set of test questions with known answers. The rule behind these steps is to fix only the part at fault.